**I'm on the Free plan. Do I have to pay for Pro before I can use Claude Skills?**

No upgrade is needed. Claude Skills, which package your way of doing a task so that Claude applies it automatically, are available on the Free, Pro, Max, Ultra, Team and Enterprise plans.

Having an eligible plan is only one of two requirements, though. The setting called Code execution and file creation also has to be turned on, because Skills run in Claude's secure sandboxed computing environment. On Free, Pro, Max and Ultra, you can confirm it yourself in Settings > Capabilities. On Team and Enterprise, an organization Owner controls it.